Conversation intelligence is one of the connector categories in Anthropic's sales plugin, part of the knowledge-work-plugins GitHub repository. Its placeholder, the name shared across plugins, is `~~conversation intelligence`. The included servers are Gong, Fireflies, Zoom and Otter.ai. Three further products, Granola, Fathom and Chorus, are listed as other options in the plugin's CONNECTORS.md and are not among the included servers.